# Comparison: Subagents and Plugins in the Claude Automation Recommender

Subagents and plugins are two of the Claude Code automation types covered by the claude-automation-recommender skill, found in the claude-code-setup plugin of anthropics/claude-plugins-official. Subagents are specialized reviewers or analyzers that run in parallel, while plugins are collections of skills that can be installed.

The skill's decision framework separates them by need. It calls for a subagent when specialized expertise such as security or performance is required, or for parallel review workflows and background quality checks. It calls for a plugin when a project needs multiple related skills, wants pre-packaged automation bundles or seeks team-wide standardization. Repetitive post-edit actions, protection rules and validation checks are assigned to a third type, hooks.

**Subagents by codebase signal**

| Signal | Subagent | Purpose |
|---|---|---|
| Large codebase (>500 files) | code-reviewer | Parallel code review |
| Auth/payments code | security-reviewer | Security audits |
| API project | api-documenter | OpenAPI generation |
| Performance critical | performance-analyzer | Bottleneck detection |
| Frontend heavy | ui-reviewer | Accessibility review |
| Needs more tests | test-writer | Test generation |

**Plugins by codebase signal**

| Signal | Recommendation |
|---|---|
| General productivity | anthropic-agent-skills, a core skills bundle |
| Document workflows | The docx, xlsx and pdf skills |
| Frontend development | The frontend-design plugin |
| Building AI tools | mcp-builder, for MCP development |

Frontend work appears in both tables. A frontend-heavy codebase matches ui-reviewer on the subagent side, and frontend development matches frontend-design on the plugin side.